A computer use integration on Amazon Bedrock that ran on Claude Opus 5.5 or Claude Sonnet 5.5 can start failing with a 400 error once the model changes to Claude Opus 5.6. The tool version explains it when the request still declares `computer_20251124`, which those two models allow on Bedrock and Claude Opus 5.6 refuses. To get requests working, stop sending the old version's beta header, revise the agent loop that executes Claude's actions, and switch the declaration to the toolset named `computer_toolset_20260801`.